**When text instructions are enough for a skill**

Some tasks have several valid approaches, some turn on decisions that depend on context, and some are guided by heuristics. For any of these, the person writing a skill for Claude is advised to use text-based instructions. The skill-creator guide in Anthropic's financial-services repository, which matches a skill's specificity to the task's fragility and variability, calls this level high freedom.